**Describing an ad-hoc server or an OAuth client on the command line**

To specify an ad-hoc Model Context Protocol server for a terminal session, you can use `--server-url`, `--transport`, `--header`, `-e`, and `--cwd`, known as the shared server-selection flags, along with `--protocol-era`. To supply OAuth client settings, the flags are `--client-id`, `--client-secret`, `--client-metadata-url`, `--client-config`, and `--callback-url`. Both sets work with the MCP Inspector TUI, the terminal interface of the MCP Inspector.